A below-level student may get a less complex text or more worksheet scaffolds than classmates, but should not be handed a lower type of disciplinary thinking. That student also investigates the same essential question and the same historical, geographic or civic phenomenon as the at-level and above-level groups. Besides reading complexity and worksheet scaffolds, tiers may vary in the extension or reflection prompt and in optional supports the teacher provides while conferring. These limits come from rule R6, "Invisible modifications," in the social studies reference of `k12-lesson-differentiation`, one of Anthropic's agent skills for K-12 teachers.